`createStream()` is the method through which Anthropic's PHP SDK streams responses from the Claude Messages API. Two other Anthropic SDKs, the ones for Python and TypeScript, provide multiple ways to stream such responses. In the Python SDK, a stream can be either sync or async. Each SDK's own documentation gives the details.